**Non-deferred tools in the `tools` array**

A non-deferred tool is a `tools` entry declared without `defer_loading: true`, and a tool search tool counts as one. Keep at least one in Claude Messages API requests. If every tool is deferred, the request gets a 400 error unless two conditions hold together: it sends the `inline-tools-2026-09-15` beta header, and `messages` contains a `tool_addition` block. Under those conditions the request avoids that error, but the first tool defined by value (sent as a full definition in a system message) costs one full prompt cache miss.